Called without extra parameters, `/v1/organizations/workspaces/{workspace_id}/rate_limits` answers a narrow question in the Claude Rate Limits API: which limits does this workspace override? An override is a value stored on the workspace itself. The default response is therefore only part of the picture, since limits that the workspace takes from its organization are left out. Passing `include_inherited=true` adds those inherited values. The endpoint belongs to the Admin API, and keys scoped to a single workspace don't work with it.